"Which dated version should I pin?" asks a developer adding Claude Opus 5.6 to a language-exchange app. He has been looking for a longer name with a date at the end, plus a short nickname that points to it.

Neither exists. `claude-opus-5-6` is a fixed model ID with no date suffix and no separate alias, so his config needs only this string:

```text
claude-opus-5-6
```

The same ID applies on the Claude API, Claude Platform on AWS, Claude Models on Google Cloud (both Anthropic managed and Google managed), and Microsoft Foundry. On Foundry, he would create a Claude Opus 5.6 deployment and send that deployment's name as the model ID. Amazon Bedrock differs: its `bedrock-runtime` endpoint uses `global.anthropic.claude-opus-5-6`.

Setting the ID is only the first step, as requests that worked on an older model can return a 400 error on Claude Opus 5.6.